**Three ways Celigo moves data: flows, syncs and APIs compared**

The Celigo plugin, listed in the Claude marketplace, is for building integrations on the Celigo platform with AI. It contains 30 skills, which cover flows, syncs, connections, exports/imports, mappings, scripts, settings forms, B2B/EDI, AI agents, APIs, topics, file storage, integrations, templates, access control, and troubleshooting. Three of those skills deal with Celigo resources that carry data between systems, and each resource has its own definition.

| Skill | What it builds | How the resource works |
|---|---|---|
| building-flows | Celigo flows | Pipelines that move data from source systems to destination systems, on a schedule or in response to events |
| building-syncs | Celigo syncs (Celigo Data Ingestion) | Managed pipelines that replicate many tables from a source application into a data warehouse |
| building-apis | Celigo APIs | Custom HTTP endpoints through which external systems push or query data synchronously via Celigo integrations |

A flow is started by a schedule or by an event, and the building-flows skill includes scheduling, chaining, and error management among its topics. A sync is defined by its scope and its destination: many tables, copied into a data warehouse, with features that include a historical backfill and incremental runs. An API differs from both in that an external system calls it, either to push data or to query it, and the exchange is synchronous. Creating APIs and proxying authenticated requests are among the uses given for the building-apis skill.